**Handover notes for the incoming Claude Platform organization admin**

These are the workspace requests that reach this role most often. A workspace is a part of our organization with its own members, Developer API keys and resource limits. We assign members in the Claude Console, which isn't done on Claude Platform on AWS or Claude Models on Google Cloud (Anthropic managed).

*New workspaces come through you.* Only organization admins can create them. Go to `platform.claude.com/settings/workspaces`, click **Create workspace**, and fill in a name and color on `platform.claude.com/settings/workspaces/new`. A second click on **Create workspace** finishes the job.

*Organization users and developers need an admin to add them.* On `platform.claude.com/settings/members`, click **Add to workspace**, select the workspace, the organization member and the workspace role, and confirm with **Add to workspace**.

*Key requests involve two kinds of role.* The Workspace Limited Developer, Workspace Developer and Workspace Admin roles let a member create personal keys and legacy workspace keys in that workspace, except in the Claude Code workspace. If someone asks about a service account key, a default workspace key or an organization-scoped key, look at their organization role, because that role decides.

*Limits take two stops.* A workspace's spend limits are set on one Console page and its rate limits on another. Completing one doesn't complete the other.

*Naming mistakes are fixable.* Select the workspace, open the three-dot **More actions** menu and choose **Edit details** to change the name or color. People occasionally ask to rename the default workspace, and the answer is no: it can't be renamed, archived or deleted.